Claude's Research capability, which investigates a request and delivers a report, launched with support for web search and Google Workspace. Anthropic widened its data access on May 1, 2025 by introducing Integrations, a way to connect apps and tools to Claude. From then on, Claude could also search any application that the user connects.